**`schedule` on a Claude Managed Agents deployment**

`schedule` is the CreateDeployment field that sets when a deployment fires sessions in Claude Managed Agents (beta). It is an object with three keys: `type`, set to `cron`; `expression`, the cron expression; and `timezone`. A deployment named "Weekly compliance scan" might use this value, which means 20:00 on Fridays in New York time:

```json
{
  "schedule": {
    "type": "cron",
    "expression": "0 20 * * 5",
    "timezone": "America/New_York"
  }
}
```